**Choosing the AWS account for customer traffic**

Two AWS accounts are available at a company that makes a warehouse robotics console. One runs the staff's internal Claude tools and has zero data retention; the other is new and empty. The company wants its Amazon Bedrock customers to control the storage for retained prompts and responses, and an engineer favors the older account because its roles already exist.

The empty account is the one to use. Setting up as an Enterprise Frontier Safeguards (EFS) platform switches off both EFS and Enterprise Data Controls at the account level, and that change could end the account's zero data retention too. For this reason a platform should avoid any account that has zero data retention or that has EFS for the company's own traffic.